For a company that uses only Claude Console, with neither a Team nor an Enterprise plan, single sign-on (SSO) setup can proceed once the Identity settings page appears in Console. That page becomes visible after a parent organization, which holds the SSO settings, has been created for the Console account. Creation isn't automatic in this case, and the way to obtain a parent organization is to request one from Anthropic's Sales team.